**Q: Anthropic C# SDK 13.10.0, using `AnthropicBedrockClient`. Request bodies still contain `\uXXXX` escapes. Wasn't that removed?**

Not for every request. Version 13.10.0 (2026-11-17) stopped escaping `+`, `<`, `>`, `&`, `'`, backticks and most non-ASCII text in request bodies, but any body that the SDK rewrites stayed escaped. That exception covered:

- requests through `AnthropicVertexClient`
- requests through `AnthropicBedrockClient`
- some requests through `AnthropicBedrockMantleClient`
- some requests through `BetaRefusalFallbackHandler`

What you see is therefore expected for that version, and the JSON means the same whether it is escaped or not. One item on the list changed later: version 13.19.0 (2026-12-09) stopped escaping those characters in the bodies that `BetaRefusalFallbackHandler` rewrites.